# Which Field to Read in a Claude API `IncreaseRequestApproveResponse`

The Claude API describes a spend limit increase request through an object named `IncreaseRequestApproveResponse`. This guide matches common questions to the fields that answer them.

**What kind of object is this, and which request?** Read `type`, whose default is `"spend_limit_increase_request"`, and then `id`.

**Who was involved, and when?** The submitter is in `actor`, and whoever approved or denied the request is in `resolved_by`. The date-time fields are `created_at` and `resolved_at`.

**Where does the request stand?** Check `status`.

**How was it settled?** Look at `resolution`. Its type, `SpendLimitIncreaseRequestResolution`, describes how the request was resolved and comes in two forms, `SpendLimitIncreaseRequestDecisionResolution` and `SpendLimitIncreaseRequestAutoApprovalResolution`.

**Which period applies?** The `period` field is a `SpendLimitPeriod`, and the possible values are `"daily"`, `"monthly"` and `"weekly"`.

**What cap is configured?** Use `spend_limit`. It holds a `SpendLimit`, which is a configured cap on metered spend covering one scope and one period, or it is `null`.

**What is the member's effective limit?** Use `spend_summary`. It holds a `SpendSummary`, the per-member effective-limit report row of `GET /spend_limits/effective`, or it is `null`.

These questions account for all eleven fields: `type`, `id`, `actor`, `created_at`, `period`, `resolution`, `resolved_at`, `resolved_by`, `spend_limit`, `spend_summary` and `status`.